Renata, a trademark attorney at a three-person shop, installs an IP assistant and wonders why it wants to know what kind of workplace she is in before it asks about her enforcement habits.

She has reached the practice-setting question in the cold-start interview, the first-run setup skill of the ip-legal (IP Counsel) plugin in Anthropic's claude-for-legal repository. The skill tells Claude to ask this once, early in Part 0, so that the approval matrix in Part 4 branches correctly. The approval matrix records who approves each type of letter, or when to consult someone. Renata chooses from five options:

- Solo / small firm (no hierarchy)
- Midsize / large firm
- In-house
- Government / legal aid / clinic
- "My practice doesn't fit any of these"

If her shop has no hierarchy, the first option fits, and approval-chain questions are skipped or reframed.